Traceability is the reason Claude notes all page references while pulling financial statements into a data pack. The material pulled consists of the cash flow statement, historical income statement data and balance sheet snapshots, which can be year-end or quarter-end. When management projections are available, they are taken as well. Anthropic's datapack-builder skill, in the Investment Banking plugin, gives these instructions as the "Extract financial statements" step of Phase 1.